Back from a week off, Andre, who leads three salespeople at a solar installer, needs to know who enquired while he was away, who on the team is responsible for each person, and whether anyone has been left without a response.

One slash command in the Windsor.ai for CRM plugin, available in the Claude marketplace, covers those questions:

```
/new-leads
```

It shows the new leads and contacts of the last 7 days in the customer relationship management (CRM) system, each with source, owner and stage. Source tells Andre where the enquiry came from, owner tells him who holds it, and stage tells him how far it has progressed. The command also shows the leads with no follow-up yet. Since the window is the last 7 days, it lines up with his week away.